Setting up a channel with the Claude Tag API is the first step in turning Claude on in an approved Slack channel, done with `enabled` set to `true` (C# and Go use `Enabled`). The step also works on a channel that has been set up before. In that case the channel keeps its other settings, so values such as its instructions and model stay as they were. The API is in beta, and only Claude Enterprise organizations have access to it.